# How to retire a Claude Code self-hosted runner before its host is destroyed

A runner is the process that executes Claude Code cloud sessions in a self-hosted environment (public beta on Team and Enterprise plans).

**1. Find out how your infrastructure stops the host.** If the kill delivers `SIGTERM`, you don't need `--retire-at`: the runner drains, or keeps serving the sessions it already holds when `--defer-shutdown-max-min` is set. You need the flag when hosts are destroyed at a known wall-clock time with no signal, or with too short a grace period to drain, as with a sandbox lifetime cap or spot-instance reclamation.

**2. Pass a time a few minutes before the destruction.**

```
--retire-at <epoch-seconds>
```

**3. Know what happens at that time.** The runner stops taking new work and releases each active session through the path that `--release-idle-session-min` uses. A released session resumes on a fresh runner when the user sends their next message. Release timing depends on session state:

- **Mid-turn:** the turn finishes first. The runner then waits, at most `SELF_HOSTED_RUNNER_POST_TURN_SETTLE_MS`, for the session's process to report the turn's end to Anthropic. Before v2.1.280, release came as soon as the turn finished.
- **Background tasks still running after a turn:** the runner waits up to 60 seconds, then releases the session regardless.
- **Tasks finished, follow-up turn not yet run:** the runner keeps the session until the turn that reads their results finishes, waiting at most `SELF_HOSTED_RUNNER_BG_RESULT_GRACE_MS` for it to start.

The runner exits 0 when all sessions are released.

**4. Leave enough margin.** A turn that outlives the kill is lost even with the flag. Without it, the control plane treats a signal-less kill as a crash, records a lost worker, and requeues the session.